**Q: I run security for a high-risk agent deployment. What does the strongest level of input screening look like in Anthropic's Zero Trust guidance?**

The top tier in Anthropic's "Zero Trust for AI agents" guide is called Advanced. It is aspirational for most organizations but is the baseline for high-risk deployments or stringent regulatory requirements. For input sanitization, the Advanced capability is multi-layer validation with constitutional classifiers and spotlighting. Implementation has three parts. First, run multiple detection methods in sequence. Second, use AI-based classifiers trained on adversarial examples. Third, apply spotlighting techniques that clearly delimit untrusted content, which helps the LLM tell system instructions from user input. These layers add to the schema validation, length limits and pattern matching of the Foundation and Enterprise tiers.